Create an agent, set up an environment, start a session, stream the responses: this is the by-hand sequence for a first autonomous agent on Claude Managed Agents (beta). Developers who use Claude Code can have it take care of setting up the agent for them. Doing so takes one command, entered in Claude Code:

```text
/claude-api managed-agents-onboard
```